# The in-app configuration window in Claude Desktop on 3P

Claude Desktop on 3P is Claude Desktop set up for third-party inference. The recommended way to build its configuration is the in-app configuration window. As you type, the window validates each value. It also shows exactly which fields your chosen inference provider requires, and it computes the network egress allowlist for your settings.

To reach the window, choose **Help → Troubleshooting → Enable Developer Mode**, then **Developer → Configure Third-Party Inference…**. On macOS these menus sit in the menu bar. On Windows and Linux they are in the application menu ☰ at the top-left of the sign-in screen.

A sidebar lists the groups of settings, arranged the same way as in the configuration reference. Complete **Connection** first, then move down through whichever other sections your deployment needs.

The **Test connection** button checks your work by sending a test request to the inference endpoint. Two cases are exceptions: some credential kinds of the **Vertex AI** provider, and in-app Google sign-in for Claude Models on Google Cloud (Anthropic managed). With either of those, you confirm the connection by sending a message.

A finished configuration can go in one of two directions. **Apply Changes** writes it to the current device only and relaunches Claude Desktop into it, which is the single-machine setup path meant for evaluation and pilots. The **Export** menu generates deployment artifacts for a fleet, which you then distribute with MDM (mobile device management) or a bootstrap server.